Two services at an online bookstore stream Claude responses through Amazon Bedrock. The recommendation widget has a guard that throws away a stray metrics item so it never reaches the display. The operations job reads that same item and charts it. Both are moving to the `anthropic` Python SDK 1.x.

The item is the `amazon-bedrock-invocationMetrics` frame, and 1.x no longer yields it, because event types unknown to the SDK are now skipped in Bedrock streams. The two services are affected in opposite ways.

For the widget, the filtering guard has nothing left to catch and can be deleted. For the operations job, the invocation metrics are lost on 1.x. That loss is a decision for the job's owner, so it should be raised during the upgrade. The SDK asks users who consumed those metrics to open an issue.